# Troubleshooting: Claude Code inherits a stale `CLAUDE_CODE_USE_VERTEX`

**Symptom.** Claude Code's provider selection is being driven by `CLAUDE_CODE_USE_VERTEX`, which you no longer want. A shell profile that you don't control exports it.

**Confirm.** Assignments are silent, so nothing announces the variable when the profile sets it. Print it in the shell where you launch `claude`:

```bash
echo $CLAUDE_CODE_USE_VERTEX
```

That form is for macOS, Linux and WSL. PowerShell uses `echo $env:CLAUDE_CODE_USE_VERTEX` and CMD uses `echo %CLAUDE_CODE_USE_VERTEX%`.

**Fix.** A settings file has no way to remove a variable, but it can set one. Give the variable an empty string in the `env` block, for example in `~/.claude/settings.json`:

```json
{
  "env": {
    "CLAUDE_CODE_USE_VERTEX": ""
  }
}
```

**Why it works.** Claude Code writes every `env` entry into its process environment, replacing what the shell passed down, so in most sessions the settings file wins over the shell. For provider selection, the empty value counts as unset.

**Caveats.**

- Subprocesses that Claude Code starts still inherit the variable with its empty value. It isn't absent for them.
- The file's value applies in most sessions, not all. Some sessions keep the inherited shell value, and a few variables are special-cased.
- Saving the file applies new and changed values to a running session's environment, but features that read their variables once at startup, such as OpenTelemetry monitoring, hold their startup values until a relaunch.
- Deleting the entry later doesn't unset it in a session that is already running. The deletion takes effect the next time you launch `claude`.